A garden-design chatbot recorded months of request bodies on an older model, and its developer wants to replay them on Claude Fable 5.2 to count conversations that lose reasoning. Some replays fail without saying anything about history edits.

Claude Fable 5.2 rejects several request shapes before the preserved-thinking check (the match between a replayed `thinking` block and the conversation that produced it) ever runs:

- `thinking.type` set to `enabled` or `disabled`
- a forced `tool_choice` of `any` or `tool`
- an assistant prefill as the last message
- non-default `temperature`, `top_p` or `top_k`

The developer should list which of these appear in the captures and convert them before measuring. The drop-block probe, the replay script in the preserved-thinking migration workflow, leaves a prefill alone. The chatbot prefilled its replies to force a plant list, so those requests return a 400 that appears in the probe's "not evaluated" line.